Organization settings > Artifacts is where admins control Claude Data for their organization. They can turn Claude Data on or off there at any time. Live sharing, which lets colleagues see a shared dashboard's results from the sharer's connections, has its own control in the same place, so admins can turn it on or off separately from Claude Data as a whole.